As long as any session references a Managed Agents environment, that environment cannot be deleted. Cleanup code in PHP should keep this rule in mind before trying to remove one. An environment that is still referenced can be archived instead, which leaves it read-only while existing sessions continue. Once nothing points to it, the beta call for removal in the Claude PHP SDK is `$client->beta->environments->delete()`.

```php
$client->beta->environments->delete($environment->id);
```